**Apart from train lookups and seat checks, what other tools does RailCore give Claude? I'm curious about managing my saved stuff.**

The RailCore connector for Indian Railways lists several more. For trips and watches there are `list_my_trips`, `list_my_watches` and `stop_watching_train`. Preferences have a pair of tools, `get_my_preferences` and `set_my_preferences`. Two others on the list are `read_ticket_text` and `railmadad_complaint_draft`. Saved trips, train watches and preferences all belong to the RailCore account that you sign in with, and you can create that account during sign-in.